The maker of a recipe-scaling app has defined an assistant and configured a sandbox for it, and holds an ID for each. Nothing is running yet, and she wonders how to bring the two together for an actual task.

In Claude Managed Agents (beta), the piece that joins them is the session: a running agent instance within an environment, performing a specific task. The agent holds the model, prompt and tools, and the environment describes the sandbox. Given an `Anthropic()` client and the `agent` and `environment` objects returned by earlier create calls, the Python SDK starts one this way:

```python
session = client.beta.sessions.create(
    agent=agent.id,
    environment_id=environment.id,
    title="Quickstart session",
)

print(f"Session ID: {session.id}")
```

The two parameter names are not parallel. The agent's ID is passed as `agent`, with no suffix, while the environment's ID is passed as `environment_id`. The resulting `session.id` is used for sending and streaming events.